**Q: Exact quadrant coordinates for page one in fsi-strip-profile?**

The fsi-strip-profile skill, from the investment-banking plugin in Anthropic's anthropics/financial-services repository, divides the first page of a company strip profile into four quadrants on a 10 by 7.5 inch slide. Each quadrant is 4.7 inches wide. The left column begins at x=0.3 and the right column at x=5.0. The top row starts at y=0.6 and is 3.0 inches tall, while the bottom row starts at y=3.7 and is 3.5 inches tall.

| Quadrant | x | y | w | h |
|---|---|---|---|---|
| Top left | 0.3 | 0.6 | 4.7 | 3.0 |
| Top right | 5.0 | 0.6 | 4.7 | 3.0 |
| Bottom left | 0.3 | 3.7 | 4.7 | 3.5 |
| Bottom right | 5.0 | 3.7 | 4.7 | 3.5 |